The judge in `/math-proof:siege`, which writes the queries for each round of a proof attempt, is told when the rounds are about to run out. In the second-to-last round, MAX_ROUNDS−1, its brief says that no more than one round can follow. In round MAX_ROUNDS the brief announces the final round and explains that the answers to its queries pass directly to the proof-writing steps, with no later round to act on them. The math-proof plugin's skill delivers both warnings through the `{HORIZON}` placeholder.